Wanting a chart that the standard output lacks, the developer of an escape-room hint generator plans to overwrite `report.html` with her own version and keep its styles in a separate folder.

In Claude's eval and hillclimb workflow, `report.html` belongs to the report builder and remains the deliverable. A custom page never takes that name. It is one self-contained `.html` file under its own name in the flow directory, with the script that builds it alongside:

```
.claude/hillclimb/<flow>/
  report.html         (from the builder)
  hint-chart.html     (her page)
  build-hint-chart.mjs
```

The last two names are her own choice. Her page shows the chart and links to `report.html` for the rest. The flow directory may not exist yet if the inputs review, where a user checks the eval inputs, comes first; in that case it is created to hold the page.